**`outputs/audit_justification.md`**

`outputs/audit_justification.md` is the audit justification document produced in Step 5b of the Intake & Assessment subskill of the Prior Authorization Review skill, in the anthropics/healthcare repository. It is a detailed, human-readable Markdown report intended for regulatory compliance and review. Its footer gives a timestamp and the system version. After writing it, Claude is told to display "Audit justification document created - outputs/audit_justification.md".